`{version}` in `GET /v1/organizations/plugins/{plugin_id}/versions/{version}` takes either a version ID or `latest`. This Claude Enterprise Plugins API endpoint returns one plugin version and requires the `read:plugins` scope. With `latest`, the response is the version that `latest_version_id` identifies at the moment of the request. The Python SDK result includes `id` and `manifest_version`:

```python
client = anthropic.Anthropic()

version = client.organization.plugins.versions.retrieve(
    "latest",
    plugin_id="plugin_01Hq3vX8kZcN2mB7pR4tY9wL",
)

print(f"id: {version.id}")
print(f"manifest_version: {version.manifest_version}")
```